**Could an env var in my shell profile be blocking `claude import`? I turned off telemetry a while back.**

Yes, that is one of the usual causes. Claude Code switches `claude import` on through a feature flag it fetches from Anthropic, and each of these variables turns off feature-flag fetching:

- `DISABLE_TELEMETRY`
- `DO_NOT_TRACK`
- `CLAUDE_CODE_DISABLE_FEATURE_FLAGS`
- `DISABLE_GROWTHBOOK`
- `CLAUDE_CODE_DISABLE_NONESSENTIAL_TRAFFIC`

With one of them set, `claude import` stays unavailable, and the command exits with code 1 after saying it is "not yet available in this build". If you keep fetching off, build the configuration yourself by adding MCP servers with `claude mcp add` and creating your `CLAUDE.md` files, skills and commands, and subagents.